**Q: I shortened an old tool result in my messages array to save tokens, and the next Claude API request got rejected. Thinking is on. What could cause that?**

Your model may run a preserved thinking check. On Claude models that do, collapsing an earlier tool result in client code counts as an edit to the conversation history. That edit invalidates every thinking block that comes after it, and the next request can be rejected as a result.

There are two fixes on those models. One is to let the API do the trimming with server-side edits in `context_management.edits`: context editing (`clear_tool_uses_20250919`) to clear old tool results, or compaction (`compact_20260112`) to summarize older turns, both through the beta endpoint. The other is to keep pruning client-side and drop the affected thinking blocks in the same pass.